**Timeline: the stages of Anthropic's buying agent**

Anthropic's buying agent is a Claude-powered chat agent that answers prospects, gets them through checkout and escalates some of them to sales reps. The stages below come from the account by Carl Johnson, a sales development leader at Anthropic.

**Initial build.** A single engineer produced the first agent on Claude Managed Agents (beta) in just a few weeks.

**Development with the sales team.** Because Claude Managed Agents and Claude Code saved engineering time, the engineers could spend more hours with subject matter experts (SMEs) in sales, a practice Johnson recommends. Testing came early and often, and iterations were quick. The code belonged to engineering, but sales and content leads reviewed and edited the system prompt themselves in the Console, and each change went to a staging agent before it reached customers.

**About a week into internal testing.** The agent was on v7. Claude Managed Agents saves each change as its own version, and the team could point new sessions back to an earlier one when needed.

**Early escalations.** The agent explains why it passes a buyer to a rep each time it does so. Most of the early reasons were things customers couldn't yet do on their own with Anthropic's self-service products, and the team used them as feedback to shape improvements.

**After launch.** Prompt changes kept shipping weekly.

**September 30, 2026.** On this date Johnson reported that the agent was holding thousands of conversations a day, around the clock. The share of conversations needing a person to help close the deal had fallen by about half. Escalated customers became opportunities more than twice as often as leads from the old Contact Sales form, and they closed about five days faster.